Suppose an administrator changes an organization's security setting, a script reads the results a minute later, and the control's entry still looks as it did before. This is possible behavior, since very recent changes, those made within the last few minutes, might be missing from the response. The delay applies to the Compliance API Security posture endpoint, `GET /v1/compliance/organizations/{organization_id}/security_posture`, even though it evaluates each control at call time.